Ten working days after first learning of an unanticipated adverse device effect is the latest an investigator may report it, and the report should be made as soon as possible. It goes to both the sponsor and the reviewing Institutional Review Board. The NIH/FDA clinical trial protocol template in Anthropic's clinical-trial-protocol skill gives this rule in Section 8.4.2, in additional example text for device protocols, and cites 21 CFR 812.150(a)(1) for it.